Values that Claude Desktop used to ignore can take effect as soon as an updated app first launches. The risk applies to devices whose MDM profile contains only app-behavior keys, and it concerns the app-behavior keys missing from that profile. An administrator should review three places ahead of time: the local configuration, the bootstrap server and the Enterprise Admin Console. Any key that no other source should alter belongs in the profile. The update that calls for this review is the move to Claude Desktop 18.19841.0 or later.